**Refactoring note: moving display logic out of a PHP Managed Agents loop**

A loop over a Claude Managed Agents session stream (beta, Anthropic PHP SDK) tends to mix two jobs: showing events to a reader and deciding when to stop. Pulling the first job into a function makes the rules for each event type easy to see.

```php
function render($event): void
{
    match ($event->type) {
        'agent.message' => printText($event->content),
        'agent.tool_use' => print("\n[Using tool: {$event->name}]\n"),
        'session.error' => printf("\n[Error: %s]", $event->error?->message ?? 'unknown'),
        default => null,
    };
}

function printText($blocks): void
{
    foreach ($blocks as $block) {
        if ($block->type === 'text') {
            print($block->text);
        }
    }
}
```

Three details must survive the move.

The `default => null` arm stays. The `match` names only three types, while the stream also carries others, such as `session.status_idle`. The default arm lets those pass through untouched.

The block type test stays as well. An `agent.message` does not hold a single string. Its `content` property is a list of content blocks, and `text` is read only from a block whose `type` is `text`.

The error arm keeps both of its guards. The nullsafe `?->` covers an event with no error object, and `?? 'unknown'` supplies a fallback when there is no message to show.

Note that `render()` returns nothing, which matches how errors are treated. Printing a `session.error` does not end the loop. The caller invokes `render($event)` for each event and moves on, and only status events (an idle session that is not in `requires_action`, or a terminated one) cause a `break`.